`model` and `usage` belong on an error row in a Claude app eval's errors sidecar (`errors.jsonl`, the log of attempts that failed without a scorable output) whenever the call completed. The usage on those rows counts in any spend accounting for the run, since billed-but-failed spend is still spend.